**`no_response` in Claude Code's `system/api_retry` event**

`no_response` is an optional object on the `system/api_retry` event, which Claude Code emits in `stream-json` output ahead of retrying an API request. It is present only when the failed attempt got no response headers in time. Inside it, `waited_ms` records how long that attempt waited, and `retry_wait_ms` gives how long the retry will wait. The object requires Claude Code v2.1.261 or later.